**If I pull someone out of our pilot role, do they keep the new unified Claude experience until they sign out or something?**

They don't keep it. Access to the new unified Claude experience, the Enterprise feature that combines chat and Cowork in a single conversation, is checked on every request. When you remove the member's role, or turn the Chat and Cowork unified setting off, they lose access. Just make sure the role you move them to doesn't grant it too: with the organization setting on, the User, Admin, Owner and Primary Owner roles all have access, and new custom roles start with All capabilities, which includes it.